A media monitoring startup keeps a spreadsheet of 90 news outlets that its analysts trust. The team wants a Claude agent to search only those outlets and intends to paste the whole column into the agent's configuration.

Web domain restrictions are the right feature, but the list is too long for Claude Managed Agents (beta, header `managed-agents-2026-04-01`). On the agent toolset, any `allowed_domains` or `blocked_domains` list for `web_search` or `web_fetch` holds 64 domains at most. This cap is one of the ways Managed Agents differs from the Messages API, which uses the same two fields.

To stay on Managed Agents, the team cuts the spreadsheet to 64 outlets or fewer and sets them as `allowed_domains` on the `web_search` entry. The limit applies per list, so the `web_fetch` entry has a separate list with its own ceiling of 64.